**Q: Which Claude models come with the AWS AI Factories option? All of them, everywhere?**

Not all of them everywhere. When Anthropic announced Claude via AWS AI Factories at AWS re:Invent, it said that customers will have access to Claude Opus, Claude Sonnet and Claude Haiku models. Claude Fable is the exception, since access to it will vary by geography.

Claude via AWS AI Factories is the offering that brings Claude models into a customer's own data center. AWS deploys and operates the infrastructure on which the models run there.